Agent Skills are what Anthropic introduced as "a new way to build specialized agents using files and folders." A skill takes the expertise, procedures and best practices of a person or an organization and turns them into a reusable capability. According to Anthropic, Claude can then apply that capability automatically, every time. A skill is stored as a folder that holds a SKILL.md file of instructions.